**Revenue ranking compared with value ranking in the lead-finder skill**

A customer list can be sorted by total revenue, or by a measure that also counts loyalty and payment speed. The lead-finder skill in Anthropic's Small Business plugin uses the second when it derives an Ideal Customer Profile, its description of the customers a business should seek more of. Its guide defines a customer worth having as one that pays well, pays on time and stays, and it ranks on all three:

```
value = total revenue x tenure in years, discounted for slow payment
```

Tenure is how long the customer has stayed, counted in years. The guide illustrates the difference with two hypothetical customers:

| | First customer | Second customer |
|---|---|---|
| Revenue | USD 40,000 | USD 22,000 |
| Days to pay | 70 | 12 |
| Tenure | Left after a year | In year four |

Sorted on revenue alone, the first customer comes out ahead. Once tenure and payment speed are counted, the guide's verdict is that the USD 40,000 customer is not better than the USD 22,000 one.

The choice of ranking feeds directly into the next step. The method takes the top 25% of customers by value and the bottom 25%, called the top and bottom quartiles, and compares those two groups only. Customers in the middle of the list are set aside, since the guide holds that the middle tells you nothing.